Priya builds levels for an indie game. Claude Code overwrote a 600-line data file for her, and she expected the review to highlight the few values that changed. It presented the old contents as deleted and the new contents as added, without pairing anything up.

This comes from how the Replay Theater mod for Claude Code handles a Write tool call, which can replace an entire file. To get the "before" text, the mod reads the file from disk just before the write happens. For files over 400 lines it does no line matching: the file is shown as all removed, then all added.

Priya's file is past that 400-line threshold, so the step can't single out her changed values. Like any step in Replay Theater, it also shows no more than 12 diff lines before "… N more lines".